Bench researchers, computational scientists and clinical scientists who work in the life sciences all fall within the intended audience of one Claude Academy program, even when they have no background in AI at all. That program is the beta course AI Fluency for Scientists, and it was designed for people who are working scientists.